A developer at an e-commerce company compares GitHub activity with the logs of her prompt-screening service. Claude reviewed pull requests all week, but none of those reviews reached her endpoint.

Her service is the AI security server for Inference hooks, which let a Claude Enterprise organization allow or deny governed requests. Some features that Anthropic runs for an organization make model calls of their own. Those calls aren't governed and aren't sent to the endpoint. They include:

- Claude Approvals (beta), which evaluates GitHub pull requests, including runs of custom classifiers that repositories define
- Claude Security scans (beta), hosted on connected repositories
- Code Review (research preview) on GitHub pull requests
- the calls that build smart reports

Her organization sees the results of these calls but not their transcripts, so the missing log entries don't point to a fault in her server.